Giulia, a grant writer, asks her nonprofit's assistant for a long funding summary. The answer ends mid-sentence with no explanation, and she cannot tell whether it finished.

The developer behind the assistant can adopt the check used in the Model Context Protocol (MCP) client tutorial for TypeScript (TypeScript MCP SDK 2.0.0 or higher). The Messages API response carries a `stop_reason`, and the value `"max_tokens"` means the reply reached the token cap set on the request. The tutorial first collects the text received so far into `finalText`, then adds a notice and ends the query loop:

```typescript
if (response.stop_reason === "max_tokens") {
  finalText.push("[Reply cut off at the max_tokens limit]");
  break;
}
```

The tutorial sets `MAX_TOKENS` to 10000 for `claude-haiku-5-5`. That model thinks adaptively unless told otherwise, and `max_tokens` caps thinking plus the reply, so the value must leave room for both.